# Worked example: two warnings in a draft `access_policies` array

An admin setting up the Claude Office add-in with the claude-for-msft-365-install plugin drafts this `access_policies` value, the list of allow and deny statements that controls add-in features:

```json
[
  { "effect": "block", "action": "thumbs" },
  {
    "effect": "deny",
    "action": "file.upload",
    "resource": {
      "type": "uploaded_file",
      "identifiers": [
        { "type": "file_path", "startsWith": "//fileserver/restricted/" }
      ]
    }
  }
]
```

The text is valid JSON, yet the manifest build script warns on both statements. The first has a bad `effect`, because the grammar permits only `"allow"` and `"deny"`. The second places a `file_path` identifier on an `uploaded_file` resource; uploads have no path, so that identifier never matches one. The script would likewise warn about an unknown resource or identifier type, an operator that is missing or duplicated, or a label-name rule that lacks an accompanying GUID rule.

Both warnings need fixing now, since the add-in silently drops statements that fail the grammar and only the build check exposes them. The admin changes `"block"` to `"deny"` and removes the second statement:

```json
[
  { "effect": "deny", "action": "thumbs" }
]
```

Next comes placement. This array is short, but per-user extension attributes still can't hold it: Anthropic's Entra app carries eight keys as extension attrs, and `access_policies` isn't one. Adding further statements would also soon exceed the 256-character cap on an attr. The value belongs in the manifest or in bootstrap, the admin-hosted endpoint for per-user configuration. If this admin uses bootstrap, the identical array is supplied there as native JSON rather than as a string.